A civil-engineering startup sends Claude Opus 5.5 dense bridge-load problems. Simple questions return fine, but the hardest ones, where Claude reasons for tens of thousands of tokens, tend to die with timeouts or dropped connections. The team has been retrying them in a loop.

Thinking makes responses from the Claude API take longer. Once a request involves more than about 32,000 tokens of thinking, it can run into timeouts and connection limits. Batch processing is the recommended route for requests of that size.

A sensible split is to keep short questions as direct calls, allowing for slower replies when Claude thinks, and to submit problems likely to exceed roughly 32,000 thinking tokens through batch processing. The `max_tokens` value on those requests still has to cover both the thinking and the final text.